**Two code execution structs with different dates. Is one a mistake?**

*One file in our repo has `CodeExecutionTool20260120Param` and a colleague's branch has `CodeExecutionTool20260521Param`. I thought each Claude tool had exactly one struct in Go.*

Both are real. Anthropic-defined tools carry a version suffix in their struct names, and the Anthropic Go SDK includes more than one version of the code execution param, those two among them.

Your colleague's `CodeExecutionTool20260521Param` is non-beta. It is used on `client.Messages.New`, and its output is returned as a `BashCodeExecutionToolResultBlock`. One exception affects the result type: when another tool in the same request lists code execution in its `AllowedCallers`, the output can come back as a `CodeExecutionToolResultBlock` instead. Code execution is server-executed, so your application reads results rather than running the code.